# How to configure a `ZoomCobrowse` instance

Several Zoom Cobrowse SDK features are configured in the options object passed to `new ZoomCobrowse({ ... })`. The features reference in the cobrowse-sdk skill of the partner-built Zoom plugin (in Anthropic's knowledge-work-plugins repository) gives each option its own example, always next to `sdkKey` and `token`. The steps below show the option that each goal calls for.

**To let agents mark up the shared screen,** enable annotations, which allow drawing and highlighting:

```javascript
features: {
  annotations: true
}
```

**To hide content from agents by CSS selector,** add a `masking` option that holds a `selectors` array. The reference's list mixes a class selector, an ID selector and an attribute selector, in that order:

```javascript
masking: {
  selectors: [
    '.sensitive-data',
    '#credit-card-field',
    '[data-private]'
  ]
}
```

**To replace Zoom-generated PINs with a PIN system of your own,** turn on Bring Your Own PIN (BYOP) and put the custom PIN where the placeholder stands:

```javascript
byop: {
  enabled: true,
  pin: 'YOUR_CUSTOM_PIN'
}
```

**To react to what happens in the session,** attach callbacks to the created instance with `cobrowse.on(eventName, callback)`; in the reference's examples these are method calls and are not part of the constructor options. Three events are shown. A `sessionStarted` callback can read `session.pin` from the session object it is given, an `agentJoined` callback can read `agent.name` from its agent object, and the handler for `sessionEnded` is written with an empty parameter list.

```javascript
cobrowse.on('agentJoined', (agent) => {
  console.log('Agent joined:', agent.name);
});
```